**The policy manual in the latency cookbook's desk_agent eval looks familiar. Is it the same one the cost optimization cookbook uses?**

It is that manual, extended. The desk_agent eval in the Claude Cookbooks takes the cost optimization cookbook's policy manual and adds three parts: Section 9, a settlement procedure; Appendix A, a parts catalogue; and Section 10, which describes the assistant's three tasks. Not all of the reference material sits in the prompt, though. The assistant fetches letter templates with the `get_template` tool and catalogue rows with the `lookup_parts` tool, and reaching them through tools keeps them out of the prompt.